A grocery delivery company hosts its database on Azure and uses the connection pooler that comes built in, set to transaction mode. Its substitution-suggesting agents hold sessions that the developer can't afford to lose during an upgrade.

That pooler is PgBouncer, and Azure's built-in one counts for this upgrade case. In transaction mode, self-hosted Claude Managed Agents 0.20.0 needs PgBouncer 1.26 or later, or agents' sessions can end permanently. Moving PgBouncer up first is no answer, because the old release can stall behind 1.26 or later.

The way through has three stages:

1. While the old release is running, leave transaction mode, either by connecting directly to the database or by switching PgBouncer to session mode. Requests can fail during the switch.
2. Upgrade to 0.20.0.
3. Return to transaction mode, on PgBouncer 1.26 or later, only when you're sure that you'll keep 0.20.0.